No more than 900 words are allowed for the Summary of a trial forecast report after copy editing. The hard ceiling is 3,500 words, tables included, for the narrative body titled "How the forecast is built", 2,500 words for the appendix and 3,000 for a chapter. A relative limit applies as well: the edited text should run to 60–90% of the input and must never exceed it. These lengths are set for Claude in `copyedit_section.md`, which is the copy-editing prompt of Anthropic's Clinical Trial Forecast skill.